Claude Models on Google Cloud (Anthropic managed) supports two of Anthropic's data handling arrangements. Legacy zero data retention (Legacy ZDR), which keeps prompts and responses from being stored at rest after the API response is returned except where needed to comply with law or combat misuse, is available on request. HIPAA readiness, under which data can be retained with safeguards for protected health information (PHI), is offered too and has its own requirements on this platform.